**Asking Claude about company-wide usage and spend**

Lena, a budget analyst at a software company, would rather type "how much did we spend?" than assemble the figures by hand. She also wants the answer split by group, such as Engineering and Sales.

In a Claude Enterprise organization where Smart Reports MCP (beta) is turned on, a member whose custom role sets Analytics to "Can view" can ask Claude about usage and spend across the whole organization. Questions about individual sessions work only if an owner allows them.

Splitting answers by group takes a second grant: the role also needs permission to view Identity & Access. An Owner opens Lena's role in Organization settings > Roles, sets both Analytics and Identity & Access to "Can view" on the Permissions tab, and clicks "Save role." These admin permissions take effect only if Lena's role is set to "Custom."